**Troubleshooting: the fingerprint list and the tunnel's page disagree (Claude Enterprise MCP tunnels)**

During the response to a compromised MCP tunnel, an engineer prints the certificate authority (CA) fingerprint of each install, and an Owner compares the list with **Certificates** on the tunnel's page. These entries cover results that don't line up.

**An install prints nothing.** If that install has ever connected to this tunnel, its proxy can be using an old CA that the command doesn't print. Look up the old fingerprint in your records and add it to the list.

**An install prints a fingerprint that the Owner doesn't find under Certificates.** The fix is the same, under the same condition: for an install that has ever connected to the tunnel, add the old fingerprint from your records.

**You returned to the old CA, and the new one isn't on your list.** Ask whether any proxy, including one on an added host, might still serve a certificate from the new CA. If one might, add the new CA's fingerprint.

**Nothing is unknown, but your CA was revoked.** Calls keep failing until the CA is replaced. Work in this order:

1. If a connect token leaked, have new connect tokens deployed.
2. Ask the engineer to follow the "If the CA was revoked" procedure.

This case applies only when the comparison turned up no unknown certificate or token, because the unknown case comes first and leads to the compromise response.

**The comparison is done, and the next step is unclear.** Go back to the step of the compromise response that sent you to the check and carry on. A tunnel that already failed the check doesn't need another one.